**Support playbook: sorting "I couldn't log in with Claude" tickets**

Start every ticket with one question: did the person land back in our app, or did they stop on an error page? The answer separates two kinds of failure in signing in with Claude, a Beta Service whose behavior can change.

**They came back, and the redirect carried `access_denied`.** This error covers two situations: the person declined the request, or the person isn't able to approve it. Don't reply with "It looks like you cancelled." Say that the sign-in didn't complete, and point to one of our other login methods.

Certain people are unable to approve any sign-in request at all. One example is someone whose memberships are all in Claude Enterprise organizations, where one of those organizations has verified the domain of their email address. For that person, the other login method is the useful answer.

**They stopped on an error page with no redirect.** Route these tickets to engineering, which checks two causes in a standard authorization request:

1. A parameter is missing or invalid. The code that builds the request needs a fix.
2. The request asks for a scope (a named permission such as `email` or `profile`) that isn't allowed for our app. Someone turns that scope on from the app's **Permissions** tab, or the code stops asking for it.

A note for engineers reading logs: the second cause looks different at the pushed authorization request (PAR) endpoint and the token endpoint, where a disallowed scope comes back as `invalid_scope`. The remedy is the same.